An online tutoring company learns about Anthropic's flags on its traffic only when someone remembers to look, and the team wants a scheduled job to catch them early. The Safety Cases API fits. It is in beta and belongs to the Compliance API on Claude Platform. A Safety Case lists flagged messages, and the team has 7 calendar days to notice it, investigate, and respond, so the job should check regularly.

The first run leaves `updated_at[gte]` out. As the job reads results, it stores the largest `updated_at` it has seen. Each later run sends that stored value as `updated_at[gte]`, and the API returns the Safety Cases that opened, closed, or got a Safety Notice (a message from Anthropic) since that time. One saved timestamp therefore lets the tutoring team pick up where the previous run stopped.